**First time touching this. We already pull the Activity Feed, so what's my checklist before calling the Access Transparency transparency log?**

You likely have what you need, since the log (in beta, part of Access Transparency, which is available to eligible customers) reuses the Activity Feed's key and scope. Confirm that:

- the Compliance API is enabled for your organization;
- your Compliance Access Key carries the `read:compliance_activities` scope;
- each request puts that key in `x-api-key` and includes `anthropic-version`.

This call reads the latest checkpoint, the log's signed summary:

```bash
curl --fail-with-body -sS \
  "https://api.anthropic.com/v1/compliance/transparency_log/checkpoint" \
  -H "x-api-key: $ANTHROPIC_COMPLIANCE_ACCESS_KEY" \
  -H "anthropic-version: 2026-10-21"
```

Expect a `404` until the first Access Transparency event after enablement has been recorded, because that event is what creates the log.